**Selecting a line or paragraph by clicking**

Selecting a whole line or paragraph is the typical outcome of pressing the left mouse button three times. The Claude Messages API browser toolset offers that gesture as a single action and allows two ways to aim it: a coordinate in the viewport, or a reference to an element on the page. The input object is `BrowserTripleClickInput`, and the action's name is `triple_click`.